Tomás writes technical documentation and uses a style-checking add-on for Claude Code that another team publishes. It fails to update, and he wonders which of his own settings to change. The error includes `An npm plugin source must name a registry package`.

The fix belongs to someone else. The add-on is a plugin listed in a marketplace, the catalog Claude Code installs plugins from, and its entry uses an `npm` source whose `package` value Claude Code refused. The marketplace's owner has to change that entry. Tomás only installs the plugin, so his step is to report the message, which names the refused value and the reason, to the owner.

The owner then has two options. One is to change `package` to an accepted value: a registry package (`name` or `name@version`) or a link to a tarball file. The other is to switch the entry to a `github`, `url`, or `git-subdir` source.